**Is it true that Lazy AI was partly built using Lazy AI?**

It is, by the company's own account. Anthropic's case study on Lazy AI, a platform that uses Claude to build web apps from conversational prompts, reports that the company used its own platform to build and maintain its website and its internal tools. Co-Founder & CEO Peter Szalontay put it this way: "I've built personal projects and even a large part of Lazy AI was built on Lazy AI!" His statement covers a large part of Lazy AI, not all of it.